**Docker's restart delay and the runner's Compose recipe**

The Docker restart policy `restart: always`, used in the Compose recipe for a Claude Code self-hosted runner, doesn't relaunch a failing container at a constant fast pace. Docker waits longer before each restart of a container that keeps exiting, up to a ceiling. A runner that can't start therefore avoids a tight restart loop under this recipe. Runners are the processes that execute Claude Code cloud sessions inside your network, as part of self-hosted environments, in public beta on Team and Enterprise plans.

```yaml
    restart: always
```